**Four mistaken assumptions about custom MCP tunnel images**

Claude Enterprise customers whose HTTP forward proxy intercepts TLS may have to rebuild the tunnel stack's images, `tunnel-gateway` and `tunnel-client`, so that they trust the proxy's certificate authority (CA). These assumptions lead that work astray.

**"Adding a CA is harmless, so both images should get it."** Trusting the CA is required for any image whose connections are inspected, yet it also allows the forward proxy to read tokens. Rebuild only what your inspection choice requires.

**"Docker or Helm would refuse a bad release."** They wouldn't. The chart and both images are signed by Anthropic's release workflow, but Docker, Helm and Argo CD leave the signatures unchecked. Verify them yourself with cosign 3 or later ahead of each install or upgrade.

**"Whatever digest the registry shows is fine if it verifies."** Older signed releases verify too. The chart version and the chart, gateway and client digests (all prefixed `sha256:`) have to come from the MCP tunnel releases page.

**"An image built on a signed image is signed."** Your build has no signature from Anthropic. The cosign check speaks only for the published image underneath, and keeping your own images current is your responsibility. Build from the digest that you verified:

```bash
docker build --platform linux/amd64 --build-arg IMAGE=us-docker.pkg.dev/anthropic-public-registry/images/tunnel-gateway@<gateway-digest> \
  -t registry.example.corp/tunnel-gateway:<chart-version>-1 . &&
  docker push registry.example.corp/tunnel-gateway:<chart-version>-1
```

The command runs in the directory holding the CA certificate and the Dockerfile that copies it in. Swap `linux/amd64` for the platform of your nodes or host and `registry.example.corp` for your registry. Pick a tag that you haven't used before on every build. `tunnel-client` follows the same pattern with `<client-digest>`.